The "Upgrade checklist" in the Zoom plugin's React Native Video SDK version-drift guide lists five steps for developers who are upgrading:

1. Compare the wrapper package version and exported type signatures.
2. Re-check join config/property names and enum constants.
3. Re-test the full lifecycle.
4. Re-validate event types used in app listeners.
5. Re-run smoke tests on both iOS and Android.

The wrapper in step 1 is the React Native wrapper, which the guide says may drift independently of the native Video SDKs and the docs. The Zoom plugin is a partner-built Claude plugin in Anthropic's knowledge-work-plugins repository.